**Short prompts work fine, but my long-running Claude calls from Python sometimes die with no response at all. They aren't streamed. What's the usual culprit?**

An idle connection is one likely cause. Some networks might drop a connection that has been idle for a certain period. When that happens, the request can fail or time out without your code receiving a response from Anthropic.

Two pieces of guidance follow for the Anthropic Python SDK. Consider the streaming Messages API for longer-running requests, for example by passing `stream=True` to `client.messages.create()`. Also avoid setting a large `max_tokens` value on a request that doesn't stream. The SDK sets a TCP keep-alive option too, which reduces the impact of idle connection timeouts on some networks.